Queries made by the Claude Office add-in's native web_search and web_fetch server tools egress to Anthropic's third-party search provider. An admin who wants search served from inside the network can attach their own search tool through `mcp_servers`, a JSON array of customer-hosted MCP servers, and turn the native tools off by adding the slug `web_search` to `disabled_features`. The plugin's documentation says the model then uses the admin's tool. The user-facing web-search toggle disappears as well, and code execution is not affected.

```bash
disabled_features='web_search'
```